Prompt hillclimbing, the loop of editing a prompt and keeping changes that improve an eval, starts only after the model is fixed in a cost-reduction search for a Claude app. Prompt wins are tied to the model they were found on. Measured gains of +30 and +15 points on two model families were each model-specific and did not transfer. One newer model also had a failure mode that prompting could not address at all. Climbing before the model is frozen wastes the climb.